Deeplinks and assertions each have a tool in the Grafana plugin that the Claude marketplace lists on claude.com. The one for assertions is `get_assertions`, and the one for deeplinks is `generate_deeplink`. Both sit in the same list as tools such as `create_incident` and `get_annotations`. The plugin is named the Grafana MCP Server and is described as "An MCP server giving access to Grafana dashboards, datasources, alerting, and more".